To spend fewer tokens when pointing Claude Code at a file, type the path with nothing in front of it, as in "look at the `validateToken` function in `src/auth.ts`". Claude can then open the file and read just the part that matters. One character changes this: the prefix that loads the complete file into context, and brings that file's `CLAUDE.md` tree with it, is @. Writing `@src/auth.ts` therefore works against a user who is trying to conserve tokens.